**Q: We already run EKS. What has to be in place before I put Claude apps gateway on our cluster?**

The EKS track of the Claude apps gateway on AWS example assumes a cluster that already exists. On your own machine, install `kubectl` and `eksctl`. The cluster needs an IAM OIDC provider and the AWS Load Balancer Controller.

Two network conditions also apply. The cluster must be on the example's VPC (`$VPC_ID`) so that the pods can reach the private endpoint of the Amazon RDS for PostgreSQL database. The database's security group, `claude-gateway-db`, must admit the cluster's pod or node security group in place of `$GW_SG`, the group that the ECS Fargate service uses.

This setup is a working example for customer-managed infrastructure, not a supported production deployment.